**Does every team need its own AWS credentials to use Claude on Bedrock?**

*At my company, several product teams want Claude through Amazon Bedrock. I always believed that meant access keys and IAM roles for each of them, and nobody wants to look after all that. Is there another way in?*

AWS credentials aren't the only option. Claude on Amazon Bedrock also accepts bearer token authentication, where a token takes their place. It suits corporate setups like yours, in which teams need Bedrock access but don't want to manage AWS credentials, IAM roles or account-level permissions.

For the `bedrock-runtime` endpoint, a team has two ways to supply its token. It can set the `AWS_BEARER_TOKEN_BEDROCK` environment variable, or it can hand the token to an Anthropic SDK client when constructing it.